**The `systemPrompt` field in the Claude Agent SDK for TypeScript**

`systemPrompt` became the single field for configuring an agent's system prompt in version 0.1.0 of the Claude Agent SDK for TypeScript. That release merged two earlier fields, `customSystemPrompt` and `appendSystemPrompt`, into it for simpler configuration. Version 0.1.0 also changed the default: the Claude Code system prompt was no longer included automatically. Developers gained full control over agent behavior, and anyone who wanted the Claude Code system prompt had to set it explicitly.